**Code review: a per-organization sign-in report from the Compliance API Activity Feed**

The pull request adds a nightly report of sign-ins for one linked organization, meaning an organization that sits under a parent organization. It calls the Activity Feed with the parent organization's key, which carries the `read:compliance_activities` scope:

```bash
curl --fail-with-body -sS -G \
  "https://api.anthropic.com/v1/compliance/activities" \
  --data-urlencode "organization_ids[]=$LINKED_ORG_ID" \
  -H "x-api-key: $PARENT_ORG_KEY" \
  -H "anthropic-version: 2026-10-21"
```

**Blocking: the key and the filter don't fit together.** The feed records a sign-in or sign-out once, for the parent organization. It then writes a separate copy for each linked organization concerned, and that copy has its own `id` and names the receiving organization in `organization_id`. The report wants those copies, but a parent organization key never returns them, and `organization_ids[]` doesn't change that. Either switch to a key restricted to the linked organization, or keep the parent key and drop the filter to read the originals.

**Types to expect.** With the restricted key, `sso_login_succeeded`, `magic_link_login_succeeded`, `social_login_succeeded` and `user_logged_out` arrive as copies for the organizations the member belongs to. Only two other groups are copied: failed sign-ins and security setting changes.

**Scope of the restricted key.** Activities that belong to a member's account rather than to one organization are returned only to a parent organization key. The linked organization's key gets copies of sign-ins and sign-outs instead. An organization with no parent doesn't receive account-level activities at all.

**History.** The description promises a year of trend data on the first run. Copies aren't backfilled, and activities from before December 2026 have none, so the linked organization's copies cannot cover that earlier period.